**Do I have to log in and start a session to test a Claude Code mod?**

*I'm new to mods and assumed the only way to check one is to open Claude Code and poke at it by hand. Is there something automated, and does it need a connection?*

You can write automated tests for a mod, which is a Claude Code plugin whose hooks module reacts to events, and run them straight from your shell. The command needs no session, no sign-in and no network. Run it from the mod's own directory, so for a mod in `first-mod` you change into that directory and enter:

```bash
claude plugin test
```

Each test fires the events that the mod's hooks handle and checks the outcome. Use Claude Code v2.1.287 or later for mods.